**Do I need to leave the Claude Duet app open until a job finishes? And what if the site I need has no connector?**

You can close the app. Claude Duet works on its own computer in the cloud, which lets it keep going after you leave. Connectors are the links between Claude and apps such as Gmail or Slack, and for a website that doesn't have one, Claude Duet uses its own browser, also in the cloud. During the research preview you can't watch it work in that browser or take the browser over. The preview is invitation-based and covers Pro, Max, and Ultra plans in the US, India, Indonesia, Brazil, and Japan.